The `order` query parameter of `GET /v1/organizations/webhooks` sets the sort direction when the Claude API (beta) lists an organization's webhook endpoints. Sorting is by `created_at`, the time each endpoint was created. The parameter is optional, takes `"asc"` or `"desc"`, and defaults to `desc`, which places the newest endpoints first. This request, with the required beta header, states the default explicitly:

```bash
curl "https://api.anthropic.com/v1/organizations/webhooks?order=desc" \
    -H 'anthropic-beta: webhooks-2026-10-07' \
    -H "Authorization: Bearer $ANTHROPIC_API_KEY"
```